# Questions about protecting the self-hosted Agent Proxy's machine from session calls

**Which setting blocks VM and disk calls?**
The `compute` type in `SELF_HOSTED_AGENT_PROXY_BLOCK_DANGEROUS_CLOUD_CALLS`, a variable that adds best-effort blocks to calls made with the proxy's cloud identity. It covers EC2 and EBS, plus Compute Engine writes and reads of serial console output or screenshots.

**What do neighboring types add?**
Examples for `secrets` are AWS Secrets Manager, the Systems Manager API, KMS, and Google's Secret Manager, Parameter Manager, and Cloud KMS. For `credentials` they are STS, IAM, some token-returning AWS calls, Google API keys, `setIamPolicy`, Cloud Build, and GKE. For `storage` they are S3 copies and batch deletes and some Cloud Storage copies. Any listed type also stops some indirect routes, including CloudFormation calls, Google Cloud batch requests, and form bodies sent to Google APIs.

**How do I confirm that the blocks are active?**
Restart the proxy and find `agent_proxy_dangerous_cloud_calls_blocked` in its log with your value. A missing line means no blocking, so update the proxy.

**Will the blocked calls stay the same?**
Not necessarily. Anthropic's per-request check enforces them, so new calls in a blocked type, or a new type under `all`, can fail on an unchanged proxy version. List types by name to fix the set of types.

**Can the Google Cloud identity keep disk access if `compute` is on?**
No. It must lack rights such as reading disks. Audit roles from each VM's disk and service account up to the organization, and include read-only roles, since some can read disks.

**What about running code?**
The identity can't be allowed to impersonate, or run code or commands as, itself, the orchestrator, or any identity with access to the proxy's secrets or a proxy, runner, or orchestrator disk. Deny code deployment in any project holding the proxy, its service account, its secrets, a runner, or the orchestrator.